Suppose an admin switches off Anthropic Human Review, the stage at which Anthropic staff can look at safety findings, in a workspace with Anthropic-managed storage. Prompts and responses in that workspace are still checked for misuse by machines, and the same is true in any workspace that uses Enterprise Frontier Safeguards. Workspaces on Legacy Zero Data Retention (ZDR) are not checked by these systems. The check that remains in place is Anthropic's automated safety monitoring.